On the settings page of a patent-drawing research assistant, each model gets a "reasoning on/off" toggle. The developer is adding Claude Fable 5.2 and needs to know what the off position should send.

For this model there is nothing to send, so the toggle should be hidden. Adaptive thinking, where Claude determines when and how much to think, is always on and can't be turned off for these Claude Fable and Claude Mythos models:

- Claude Fable 5.2 (`claude-fable-5-2`), 5.1 (`claude-fable-5-1`), and 5 (`claude-fable-5`)
- Claude Mythos 5.2 (`claude-mythos-5-2`), 5.1 (`claude-mythos-5-1`), and 5 (`claude-mythos-5`)

A depth selector suits them better. The Messages API steers adaptive thinking through `effort` in `output_config`, such as `output_config: {"effort": "medium"}`. The levels run `low`, `medium`, `high`, `xhigh`, `max`, and the Effort page lists which models support the top two.